**Background session reliability in Claude Code 2.1.196**

Background sessions became more reliable in Claude Code 2.1.196 (June 29, 2026). Their long-running commands and workflows survived the session's process being stopped, restarted or updated. This included Windows, where background shells were handed off instead of being killed. Background agent workers killed by a daemon restart were also resumed automatically from where they left off, the next time the agents view opened.